Better scientific and regulatory outcomes are what teams at Bluenote, Biomni, FutureHouse, and Novo Nordisk put AI to work to drive, according to Anthropic. Accounts of how these four teams did so are featured as examples in Anthropic's Enterprise AI Transformation Guide for Life Sciences, which describes a three-step approach to AI adoption.